A graduate student with a Claude Max plan is revising his thesis in Word and wants Claude available in the same window. He searches for an installer to download and is unsure what the product is listed as.

He can install Claude for Word for himself in three steps. First, he opens the listing named "Claude for Microsoft 365" on Microsoft AppSource, Microsoft's marketplace, at https://marketplace.microsoft.com/en-us/product/office/WA200010725?tab=Overview. Second, he selects "Get it now" to install the add-in. Third, he opens Word, activates the add-in, and signs in with his Claude account. Claude for Word is generally available to Pro, Max, Team, and Enterprise plans, so his Max account works for the sign-in.